**Can a Managed Agents session iterate against grading criteria?**

*I've built plenty of "draft, grade, retry" loops by hand around LLM calls. Before I write another one on top of Claude Managed Agents, is there something native that has the agent keep working against a rubric?*

Yes. The `user.define_outcome` event starts a rubric-graded iterate loop in a session. A rubric is a set of grading criteria, and in this loop the agent's work is iterated on and graded against it.

`user.define_outcome` is one of the six event types that a client can send, so it uses the ordinary events endpoint, `POST /v1/sessions/{id}/events`, or `client.beta.sessions.events.send` in the Python SDK. Reach for it when you want that graded loop, and for `user.message` when you only want to send a user message.